A long-term substitute has ten minutes before class and dreads a tool that answers a simple request with a questionnaire. He asks Claude for a quick check on a math topic. Step 1 (Clarify) of Anthropic's `k12-check-for-understanding` skill limits what Claude may ask him at that stage.

The step allows at most one question, and only when the answer changes the items. Two cases qualify. One is the grade, when it is not stated and cannot be inferred. The other is which standard, when the topic maps to two plausible ones. Everything else defaults silently, and the skill tells Claude never to ask about item count, format or rigor. If the substitute names the grade and his topic points to one standard, Step 1 has no question for him. A later step separately asks him to confirm the focus of the check.